**Ten-minute explanations and repeated commands**

An architecture explanation that takes ten minutes, a command typed again and again, and rework that a set workflow would have prevented are the real problems Anthropic says a good Claude Code project file addresses. Its November 25, 2025 guide favors describing a team's actual development process over theoretical best practices that sound good yet fail to match reality. By Anthropic's account, files written this way are the most effective kind of CLAUDE.md.